`search` is an entry in the endpoint map `shared/src/endpoints.ts` of the Canopy build plan, which specifies a JIRA-like project management app in the archived repository anthropics/riv2025-long-horizon-coding-agent-demo. It is a GET request to `/search`. Its input is a query described by the Zod schema `SearchQuerySchema`, and its response is described by `SearchResultSchema`.

```typescript
search: { method: 'GET', path: '/search', query: SearchQuerySchema, response: SearchResultSchema },
```